**Can streamed thinking double as a live progress feed on Claude Opus 5.6?**

*My idea: scroll the model's reasoning summary while it thinks, so users see continuous activity. Since I'm streaming, that text should trickle in the whole time, shouldn't it?*

Not with Claude Opus 5.6 or Claude Sonnet 5.6. On those two models, a thinking summary arrives only when its thinking block finishes, even in a streamed Claude API request that opts in with this Python SDK setting:

```python
thinking={"type": "adaptive", "display": "summarized"}
```

For activity while the block is in progress, use your own indicator. Show it when an event has `event.type == "content_block_start"` and `event.content_block.type == "thinking"`. Then display the summary from `event.delta.thinking` once `thinking_delta` content comes through in `content_block_delta` events.